**Q: A few weeks from now, how do I get a newer copy of the build-with-claude repo for my Cardputer? I couldn't find any updater in the cwc-makers plugin.**

Run `/maker-setup` again. According to that command, which Anthropic's cwc-makers plugin provides for onboarding a Code-with-Claude Makers Cardputer, re-running it later "just re-downloads (~500KB)", and so no update mechanism is needed. The download in question is the moremas/build-with-claude repo, about 500KB, which the command's first step places in a `build-with-claude/` directory under your current working directory. If `git` is available and that directory already exists, the command has Claude use `git pull` rather than `git clone`.